Catching skipped steps at the moment a Claude Code agent wants to finish means examining either the transcript or the criteria for completion. That is the suggestion the `/hookify` command file makes for rules whose frontmatter sets `event: stop` in Anthropic's hookify plugin. Among hookify's five event types, `stop` is the one designated for completion checks, and one of the command file's example rule names is `require-tests-before-stop`.